The term-day checklist closes the default memo template of the `termination-review` skill in Anthropic's employment-legal plugin. It lists what should be ready on the day of termination, with items tied to the rules researched earlier in the review:

```markdown
### Checklist for term day

- [ ] Final paycheck ready, correct amount, delivered per researched rule
- [ ] Continuation-coverage notices (COBRA / state analogs) prepared
- [ ] [State] unemployment notice prepared
- [ ] Severance agreement (if applicable) with the consideration period
      required for this specific situation
- [ ] Return of property / access cutoff coordinated
- [ ] [etc.]
```